The marketplace listing for Equity Research, a plugin for Claude, names four uses: Earnings Analysis, Initiating Coverage, Idea Generation and Morning Note. Each appears under the heading "You can use Equity Research to:" and comes with one example prompt. The examples concern AAPL earnings results, a report on Shopify, a screen of the enterprise software sector, and a summary of overnight developments, in that order.